**Code review: tool setup in a C# service calling Claude**

The pull request adds tool search, web search and the memory tool to requests sent with the Anthropic C# SDK. All three are non-beta, so keeping `client.Messages.Create` and the `Anthropic.Models.Messages` namespace is correct. The submitted tool list was:

```csharp
Tools = [
    new ToolUnion(new ToolSearchToolRegex20251119 { }),
    new ToolUnion(new WebSearchTool20260318()),
    new ToolUnion(new MemoryTool20250818()),
]
```

**Comment 1, blocking.** The tool search entry leaves `Type` unset. `ToolSearchToolRegex20251119` requires it to be assigned explicitly. Please change that line to:

```csharp
new ToolUnion(new ToolSearchToolRegex20251119
{
    Type = ToolSearchToolRegex20251119Type.ToolSearchToolRegex20251119
})
```

**Comment 2, blocking for one deployment.** `WebSearchTool20260318` is the web search variant with dynamic filtering. It is meant for Claude 4.6 and later models, and that group includes Fable and Mythos. The PR description says the service will also be deployed on Vertex. Vertex needs `WebSearchTool20250305()`, and so do models older than Claude 4.6 and Foundry deployments hosted on Azure. Select the variant from the model and platform settings instead of hard-coding the newer one.

**Comment 3, approved.** The memory tool line is right as written: `MemoryTool20250818` constructed with no settings and wrapped in `ToolUnion`.

**Comment 4, follow-up ticket.** The ticket proposes adding the advisor tool to this same request. Unlike the three tools above, the advisor tool is beta. Its type, `BetaAdvisorTool20260301`, goes with `client.Beta.Messages.*` and the `MessageCreateParams` from `Anthropic.Models.Beta.Messages`, so plan that change as a move to the beta path.